Recruiter BFF, a job search plugin in the Claude marketplace, covers more than the decision to apply. According to its listing, it builds an interview guide from the user's own background once they land an interview, and it keeps their best answers in a story bank. The listing adds that the plugin finds fresh roles, tracks applications, and helps with the user's resume and LinkedIn.